While writing a newsletter about open standards, Lucas comes across a proposed change to the Model Context Protocol (MCP) that did not go ahead. A reader told him that "the project said no," and he wants to confirm who made that call before printing it.

He can settle the question from the proposal's status. Major MCP changes are submitted as Specification Enhancement Proposals (SEPs), and a SEP with the status Rejected is one that the Core Maintainers rejected. The label therefore identifies the decision-makers as well as the result.

If Lucas finds Rejected on the SEP, he can write that the Core Maintainers turned it down. Should the status be something else, that sentence would not match: Withdrawn means that the author pulled the proposal, and Dormant means that it had no sponsor and was closed after 6 months.